**Decision guide: changing what a Claude Managed Agents session does**

A session in Claude Managed Agents is one run of an agent. The API reference in Anthropic's launch-your-agent repository gives several ways to alter a run, and each has its own window of time.

**Does the run need a memory store?** Decide before creating the session, because a store can be attached only at creation time:

```json
"resources":[{"type":"memory_store","memory_store_id":"memstore_...","access":"read_write","instructions":"..."}]
```

**Should one run use a different model or prompt?** In the create body, pass `agent` as `{"type":"agent_with_overrides","id":"...","model":{...}}`. This form swaps `model`, `system`, `tools`, `mcp_servers` or `skills` for that session alone and creates no new agent version.

**Should work begin at creation?** Add `initial_events` to the create body, with as many as 50 `user.message` or `user.define_outcome` events. The session comes back already `running`, and no separate send is needed.

**Do tools or MCP servers need to change after creation?** Wait until the session is idle, then call `POST /v1/sessions/$SESSION_ID` with `{"agent":{"tools":[...],"mcp_servers":[...]}}`. The update stays local to the session and replaces the arrays in full, so every entry that should remain has to be listed.

**Does a running agent need new instructions?** Send `{"type":"user.message","content":[{"type":"text","text":"..."}]}` to the session's events endpoint. Steering mid-run is allowed, and the agent picks the message up at the next turn boundary. The same event type can also start or resume a session.

**Must the agent stop and change direction?** Put `{"type":"user.interrupt"}` and then a `user.message` in one `events` array.